Three methods, each given a percentage weight, make up the price target: discounted cash flow (DCF), next-twelve-months (NTM) P/E shown against peers, and EV/EBITDA. The prior target is printed beside the new one, followed by the implied upside from the current price. Just before this, the report compares the company's NTM P/E with the peer median and gives a rationale for whether a premium, discount or inline valuation is warranted. These two blocks are the Price Target Methodology and Comparable Companies passages of the earnings-analysis skill's template, in the earnings-reviewer plugin of anthropics/financial-services.